Something odd turns up in a translation bureau's first import of its Claude organization's events. Nearly everything starts on the day the administrator switched on event access, yet a handful of records carry earlier dates. The developer suspects a partial failure and plans to retry until the missing months fill in.

Retrying will not help. In the Compliance API's Activity Feed, recording is not retroactive: it begins when the Compliance API is first enabled for the organization, and activity from before that point is not backfilled.

The stray early records have their own explanation. Access Transparency events are the exception to the rule. When an organization is enrolled in Access Transparency, as this bureau is, those events are recorded even while the Compliance API is off, so the feed can include some from before enablement. The importer should accept them as valid and treat the enablement date as the start of all other activity.